# Briefing for a customer's finance team: paying for a vendor's Claude usage

A vendor whose product runs on Claude may ask you to link your Claude organization to its app. The mechanism is Linked billing, a feature of Claude Platform OAuth that is in beta on the Claude API. It lets you pay for the Claude usage in that product through your own organization.

**What linking involves.** The vendor has registered an OAuth app for its product and keeps a user profile, a record in its own organization that represents you. One of your people clicks the "Link your Claude organization" button in the product and approves the app on Claude's approval page. Only someone with the Admin or Billing role in your Claude organization can approve. You link once.

**What you are charged.** After linking, the vendor decides request by request whether it pays or you do. Anthropic bills the requests marked as yours to your organization, at your own rates, and not to the vendor. The Linked Billing Beta Terms set out how customers are charged.

**Controlling the spend.** The approver can set a monthly spend cap for the app. Reaching that cap is a usual reason for the Claude API to refuse a request billed to you. The other usual reasons are that your organization reached its monthly spend limit, that no credit on your account can pay, or that the connection between your organization and your user profile has ended.

**Leaving.** You can end the connection by unlinking the app. The vendor can end it as well, either through an Admin of its organization in the Claude Console or from its back end through the API. Anthropic doesn't inform the vendor when you unlink, so the vendor has to check for itself whether you are still linked.